Page 1 of the Impact Assessment Document, the deliverable of the Optimization Function Selection skill in Anthropic's bio-research plugin, begins by categorizing the project. The type is Basic Science, Technology Development, Invention or Custom, and a rationale says why the category fits. The page then sets out the optimization function, meaning the pair of metrics used to evaluate the project, by giving a name and definition for the X-axis metric and for the Y-axis metric. When a custom metric is used, a further rationale explains why standard metrics don't fit.